Candidates on a recruiting platform sometimes click into their video interview and nothing starts, because of a weak network or a faulty device. The platform's developer wants fewer of these failed starts.

For apps built on the Zoom Video SDK for Web, the Zoom plugin's video-sdk/web skill recommends an optional readiness gate. It uses the Zoom Probe SDK, which runs browser, device and network readiness diagnostics, and it sits before the call to `client.join(...)`.

The gate has three steps. First, the app runs the Probe SDK diagnostics. Second, it evaluates a policy with the outcomes `allow`, `warn` or `block`. Third, it starts the Video SDK join only when the policy allows. The skill labels this step optional but recommended for reliability, so a session can still be joined without it.